Credentials file rereads are how a client in an agent's sandbox finds a refreshed customer access token under Linked billing (Claude Platform OAuth, beta). They have two triggers. The first is time: the Anthropic SDK reads the file again in the last 2 minutes before the stored `expires_at`, or in the last 30 seconds for the Java SDK. The second is a `401` on a request that carried the earlier token, after which a client can read the file and send the request with the new token. The TypeScript or C# SDK on its own is the exception, because that one request fails instead.